API key authentication on Claude Platform on AWS calls for one IAM permission beyond what a policy written for SigV4 contains. The permission works at the authentication layer, maps to no API route and is not tied to any workspace ARN, so its Allow statement uses `"Resource": "*"`. The action to add for API key callers is `aws-external-anthropic:CallWithBearerToken`.